**Finding imported files after a project merge**

Files that came in with an imported duplicate project don't relocate when you choose **Merge into existing** in Claude Desktop on third-party (3P). Whether the existing project gains access to their folder depends on the version: from 20.10192.0 the merge attaches a folder that has files in it, while older versions don't attach it. To locate the files on disk, look for a folder named after the project, possibly with a suffix like `(1)` if the name was already taken. By default that folder is inside `~/Claude/Projects`.